To get correct grant-eligibility decisions as clean JSON, a developer at a scholarship portal sketches a pipeline: one Claude Sonnet 5.5 call reasons out the answer, and a second call converts that answer to JSON.

This design works, at a steep price. In testing on Claude Sonnet 5.5, dividing a JSON reasoning task into an answer request and a JSON request produced high answer accuracy and high JSON compliance, but cost and latency were both very high.

Single-request options on the Claude API are worth trying first. She can use structured outputs, which make the response text JSON matching her schema, with adaptive thinking and this line ending the system prompt:

```text
Think the problem through before you answer.
```

At `high` effort, that brings accuracy close to `xhigh` for modestly more output tokens. Running at `xhigh` with adaptive thinking is the most accurate of these settings.